**Opted-out contacts in contact-actions**

According to the contact-actions skill in the partner-built Common Room plugin (anthropics/knowledge-work-plugins), contacts who have opted out are left out of every audience. They do not appear in previews, and none of the skill's actions can reach them: they can't be enrolled in a sequence, added to a call list or exported.